**So I followed the Chief of Staff Agent example in Anthropic's claude-cookbooks up to where the Financial Analyst finishes. I think the report gets saved and logged before the user sees an answer. Have I got the ending right?**

You have. In the expected communication flow shown in the example's `flow_diagram.md`, the Chief of Staff receives the subagent results from the Task tool and then writes the report to disk. After that it triggers a post-write hook, a participant labeled "Post-Write Hook" in the sequence diagram, and the hook logs to an audit trail. The reply comes last: the Chief of Staff returns an executive summary to the user, which closes the flow that began with the sample command `/budget-impact hiring 5 engineers`.